When Claude Desktop finds no `config` file and no `credentials` file in an SSH host's AWS folder, it can't start Claude Code there. Two fixes apply before the user retries: adding the named profile on the host, or giving the user's account read access to the files. Where a launcher is meant to start Claude Code, also confirm that one is named on the host. This failure shows as the card `Couldn't start Claude Code on <host>`, whose details say `No AWS config found`.